An HTTP 409 response comes back from `POST /v1/organizations/service_accounts` (Create Service Account in the Claude API) when the requested identifier is already taken in the organization. Each service account, a named workload identity, needs a slug that is unique there. The slug has a minimum of 1 character and a maximum of 255, and it is built from lowercase letters, digits and hyphens, as in `ci-deploy-bot`. The body parameter that carries it is `name`, and it cannot be omitted.